A research team lead worries that what one agent learns about a company will be lost once its session ends. In the Research Desk, an Anthropic workshop sample in the anthropics/cwc-workshops repository built on Claude Managed Agents, every filing analyst writes what it learned into a shared memory store that the desk keeps. The filing-analysis rubric, which grades each analyst's work on one ticker, checks this step with the criterion "Memory note written".

Three things must hold. A note has to exist in the desk memory at the path given in the `memory_note_path` field. That note must cover the same filing as the rest of the analysis. The sections of the note template must also be present.

To apply the check, the lead reads `memory_note_path`, looks for the note at that location, and confirms both the filing it covers and its sections.